To show what his tuning achieved, the developer of a Claude-powered hiking-route describer copies three figures into a status update: the best result from the model comparison, the best from the effort tests, and the best from the prompt edits. Stacked together they look like a large saving.

That summary falls into a known pitfall of eval-driven cost-reduction searches. Those figures are per-round selection scores, the scores that picked each winner. Three sequential selections, each made on the data that chose it, overstate the combined win.

He should report the final joint confirm instead. This is Step 5 of the search order: a pre-registered run of the full (model, prompt, effort) configuration at n>=3, on held-out cases if any exist, judged by the quality-band, cost-margin and mechanism gates. Some shrinkage from training to holdout results is expected.